Adding tools from an MCP (Model Context Protocol) server partway through a Claude beta Messages API conversation can target one tool or all of them. To offer the whole toolset of a server, the `tool` of a `tool_addition` block gives just the `server_name` and uses `mcp_toolset_reference`. To offer one tool, it supplies the server name plus the tool's remote `name`, matching the pair found on `mcp_tool_use`, and uses `mcp_tool_reference`.

```json
{"type": "mcp_toolset_reference", "server_name": "docs"}
```

```json
{"type": "mcp_tool_reference", "server_name": "docs", "name": "search"}
```